**Giving Claude a chance to retry after invalid tool input**

When a Claude API tool with `eager_input_streaming` (unbuffered, unvalidated input) delivers input that fails validation, the client skips execution and sends the raw text back. This needs the `tool_use` block in hand, as with raw SSE or a manual loop past `get_final_message()` in Python or `finalMessage()` in TypeScript. Serializing through a JSON library escapes any quotes, which concatenating strings would not do. In Python, the text goes under `INVALID_JSON` in a result marked `is_error`:

```python
result = {
    "type": "tool_result",
    "tool_use_id": tool_use_id,
    "is_error": True,
    "content": json.dumps({"INVALID_JSON": raw_input}),
}
```